**Starting a Claude Code agent team**

An agent team in Claude Code is started with a natural-language prompt once the experimental feature is enabled. Describe the task and the teammates you want:

```text
I'm designing a CLI tool that helps developers track TODO comments across
their codebase. Spawn three teammates to explore this from different angles:
one on UX, one on technical architecture, one playing devil's advocate.
```

Claude populates a shared task list if the session has the Task tools, spawns a teammate for each perspective, has them explore the problem, and synthesizes their findings at the end. This prompt works well because the three roles are independent.